"I know we're skipping things, but I can't remember which lesson explained what," says Dan, a developer whose team asks Claude for help in its release channel. He took the Claude Academy course "Introduction to Claude Tag" and has been scrolling back through the lessons at random, hoping to find the parts that apply.

The course's team-habits checklist does that lookup for him. It lists habits for working with Claude, answered for one channel. Whenever Dan answers "no" to a row, the checklist shows two things: one thing to try, and the lesson that covers it. He fills it out for the release channel, reads the suggestion attached to each "no," and reopens only the lessons that those answers name.